**I committed `"allowNestedUserNamespaces": true` to our repo's `.claude/settings.json` so the whole team gets it, but Claude Code acts as if it isn't there. What did I miss?**

Claude Code ignores a `true` for `sandbox.allowNestedUserNamespaces` when it comes from a project's `.claude/settings.json` or `.claude/settings.local.json`. Only three places can turn it on: your user file `~/.claude/settings.json`, JSON passed with the `--settings` flag, and managed settings that your organization deploys.

One more condition overrides all three. In a session where the environment variable `CLAUDE_CODE_SUBPROCESS_ENV_SCRUB` is `1`, a `true` is ignored no matter where it was set.

A `false` works differently: it counts from any file, by the usual settings precedence. The key, which lets sandboxed commands on Linux and WSL2 create user namespaces and loosens Bash sandboxing, needs v2.1.305 or later.